**The mods folder in Claude Code 2.1.326**

A session's mods folder is treated more strictly from version 2.1.326 of Claude Code onward: edits made in it ask for permission more often. The same change reduced the number of folders that sandboxed commands can write to. For the case where every edit asks, the Claude Code changelog gives a remedy, which is to remove any link in the mods folder that points to an unreadable path or a network path.